**Session state in the bash tool**

Session state, for the Claude API bash tool (`bash_20250124`), means the environment variables and working directory that survive from one command to the next. It lives client-side: your application preserves it by keeping a single bash process running across Claude's tool calls and sending every command to it.

```python
commands = [
    "cd /tmp",
    "echo 'Hello' > test.txt",
    "cat test.txt",  # The session is still in /tmp
]
```

Run in one session, the third command executes in `/tmp` and reads the file that the second command wrote there.